# Troubleshooting: Your MCP SDK Has No Beta for the Upcoming Specification

**Symptom.** You build a Model Context Protocol (MCP) client or server and want to test against the frozen scope of the next specification release, but your SDK has no beta, or its beta lacks something you expected.

**What should have happened.** Under SEP-3398, the MCP process proposal accepted 2026-10-14, SDKs in Tier 1 of the SDK tiering policy release betas 1.5 months before the specification. That leaves half a month for issue reports before hard freeze, the point after which specification changes need a full Core Maintainer vote.

**Checks.**

- *Tier.* The beta milestone binds Tier 1. Other SDKs are encouraged to take part and keep following their existing tier commitments.
- *Kind of feature.* The milestone covers what the tiering policy requires. It does not oblige a Tier 1 SDK to support experimental features or extensions.
- *Beta release notes.* They state which specification release the beta targets, what works, which gaps are known, and where to send feedback.
- *Readiness summary.* Release managers keep this public record of SDK versions, conformance results, gaps, owners, and expected resolution dates. SDK maintainers supply the release managers with conformance results and outstanding blockers.

**If the milestone was really missed.** A missed beta or stable milestone is escalated to the Core Maintainers and the SDK Working Group, and it is disclosed in release guidance. Do not plan on extra time: one SDK running late does not push back publication of the specification. The delay does not automatically alter that SDK's tier either, because tier decisions stay with the existing tiering policy.